# Conversation: planning a long-output job

Two engineers are adding Resumable Messages, the beta that lets a Claude turn continue over several requests with a resumption token, to a Python batch of long manuals.

**Priya:** Do we have to write the loop ourselves?

**Tomas:** Only if we want to. The Python SDK resumes for us with `Anthropic(middleware=[BetaAutoResumeMiddleware(max_resumes=3)])`. The manual route is to enable the feature on the first request and return the token of each paused response until the turn ends.

**Priya:** If we go manual, am I parsing stream events?

**Tomas:** Not with the SDK. Stream the request and call `stream.get_final_message()`. That object has the same fields as a non-streaming response.

**Priya:** Our HTTP client cuts off a whole request after a fixed time.

**Tomas:** Raise that limit to at least the server timeout, the API's own time limit at which a turn can pause. Then the client is still waiting when the response comes. That holds for automatic resuming too.

**Priya:** How do we authenticate?

**Tomas:** It depends on where we run. On the Claude API, an interactive CLI sign-in can supply the access token, and other credentials exist as well. A cloud platform takes that platform's credentials and has its own rules for this feature. We read those first, since some of them prevent a lost token or a higher cost.

**Priya:** And the cost? I assumed one turn is one charge.

**Tomas:** Every request that the API serves is billed, retries included, so we set a budget per turn.

**Priya:** Then I'll cap the retries.

**Tomas:** There is a second reason to. Retrying a failed resuming request can run server tools again.